**Fixing a wrong detail now and for later**

Suppose an account summary lists the wrong role for someone. There are two steps available. Stating the correction in the thread gets a revised answer. If the mistake is one that might recur, a further request to remember the correction for the channel keeps it for future use there. Both steps are done with Claude Tag, the @Claude a team adds to its channel, and the second relies on its channel memory.